**`gatewayInternalNetworks` managed setting**

`gatewayInternalNetworks` is a managed setting introduced in Claude Code 2.1.268. Administrators use it to allow `/login` to a Claude apps gateway on their organization's own public IPv4 block. Two gateway warnings arrived in the same release: one is shown at startup when `access_control.allow_cidrs` is empty, and the other is a one-time warning given the first time a request arrives from a public address.